**Pausing and resuming scheduled runs in Claude Code Desktop**

To stop a local scheduled task from firing for a while, you don't have to delete it and build it again later. Claude Code Desktop lets you hold its scheduled runs and bring them back with a two-way switch between Paused and Active. That switch is the **Status** control, found on the task's detail page. Open the page from the **Code** tab by clicking **Scheduled** in the sidebar, or **Routines** if the earlier name is shown, and then the task.